The Claude Console gives Claude Platform on AWS customers a real-time breakdown of their costs, and it is accessed through the AWS Console. AWS Cost Explorer reports the same product differently: it shows aggregated Claude Consumption Units (CCUs), the $0.01 USD unit in which AWS Marketplace billing for Claude is metered. Use the first for detail and the second for the combined total.